**Connection test says redirects are not followed**

The connection test for a managed MCP server (a connector that an organization deploys to Claude Desktop on 3P) can report that redirects are not followed. The remedy is to point the entry at the address where the redirect ends. A trailing slash counts as part of that address and must be kept. The administrator writes the final address into the entry's `url` field:

```json
{
  "name": "internal-search",
  "transport": "http",
  "url": "https://mcp.example.corp/mcp/"
}
```